Token counting on the Claude API (`messages/count_tokens`) is free to use, but it has rate limits measured in requests per minute (RPM). The limit depends on your usage tier:

| Usage tier | RPM |
| --- | --- |
| Start | 5,000 |
| Build | 10,000 |
| Scale | 20,000 |

If these allowances are too low for your workload, you can request higher limits.